**The time after "done" in Claude Code**

*Question:* After each response Claude Code prints something like "Cooked for 1m 6s · done 6:05 PM". I assumed the clock is when I sent my prompt. Also, can I make it show another time zone?

*Answer:* It isn't the send time. The clock following "done" marks the moment the turn finished. Two separate Claude Code settings shape it: `timeFormat` decides how the time is formatted, and `timeZone` decides which zone it's shown in. The whole line is the turn duration message, which appears while `showTurnDuration` is `true`, its default. Setting that key to `false` hides the message, so use `timeZone` when you only want a different zone.